A team lead at a baby products brand is about to let a junior colleague manage account settings through Claude. She wants to know how to tell a harmless lookup from a step that alters the account or erases something.

Subtotal: For Brands, the Claude plugin that works with verified retail purchases shared through Subtotal, labels its tools by effect. According to its listing, tools that change the account are marked as write actions, and tools that remove or overwrite something are marked as destructive. Queries about the purchase data are read-only. The distinction is relevant because the plugin does more than answer questions: it can enable or disable a retailer, manage product groups, Link tokens, webhooks, flows and team invites, and disconnect a connection. She can have her colleague check the marking on a tool before using it.